**Why silently skipping a disabled browser action breaks the conversation**

Turning off a browser capability doesn't make it safe to ignore a call for it. With Claude's browser use tool (`browser_toolset_20260801`), dropping a call leaves it without a result, and the following Messages API request is refused. The same happens when the call names an operation your code has no handler for. Reply to the block anyway and mark the reply as an error result:

```json
{
  "type": "tool_result",
  "tool_use_id": "toolu_01NRLabsLyVHZPKxbKvkfSMn",
  "toolset_name": "browser",
  "content": "Error: this member is disabled",
  "is_error": true
}
```